**Q: Here's my worry: the model sends a tool call, and before it's approved, a mod a user installed just runs the same thing itself. How does Claude Code handle that?**

The sec-default mod addresses this case. A mod is a Claude Code plugin whose behaviour lives in a hooks module, and a mod's own effects open no dialog and ask no classifier. For that reason sec-default does not let a person's mod use one of those effects to carry out a call the model sent until that call is allowed. The protection is best effort and should be treated that way. For a mod that means harm, the control is the `allowManagedModsOnly` setting.